To tell which member a spend limit row refers to, read the tagged user ID, such as `user_01WxYzAbCdEfGhJkMnPqRsTu`, in `user_id`. Next to it are `name` and `email_address`, both null when the account is unavailable or deleted, and `deleted`, which is true only for deleted accounts. These fields make up the `actor` object with `"type": "user_actor"` in responses from the Claude API's List Effective Spend Limits endpoint, `GET /v1/organizations/spend_limits/effective`. Only Claude Enterprise organizations are supported there, not Claude Console organizations.